Two spellings exist for the request ID in the Anthropic Python SDK: `_request_id` and `stream.request_id`. The first belongs to the top-level object that a method returns, and reading it on a nested object or on a message built from a stream raises `AttributeError`. The second has no leading underscore and is the one to use within a streaming helper block.

```python
from anthropic import Anthropic

client = Anthropic()
with client.messages.stream(
    max_tokens=1024,
    messages=[{"role": "user", "content": "Say hello there!"}],
    model="claude-opus-5-6",
) as stream:
    print(stream.request_id)
```